When Anthropic has verified the identity of a plugin's developer, the Claude marketplace shows that plugin with the developer tier "Verified." One plugin that carries this tier is the tool for handling Spotify ad campaigns, audiences, measurement, account access, assets and reporting with natural language and OAuth. It is listed under the name Spotify Ads API at claude.com/marketplace/plugins/spotify-ads-api.